**Selecting a model and allowing tools in a workflow**

To choose which model a Claude Code GitHub Action run uses, or to let the run call particular tools, you supply CLI arguments: `--model` for the first purpose and `--allowedTools` for the second. They go in the step's `with:` block, through the input called `claude_args`. A single argument fits on one quoted line, as shown for a tool that posts inline comments.

```yaml
- uses: anthropics/claude-code-action@v1
  with:
    anthropic_api_key: ${{ secrets.ANTHROPIC_API_KEY }}
    claude_args: '--allowedTools "mcp__github_inline_comment__create_inline_comment"'
```